According to its Claude marketplace listing, the Microsoft 365 plugin makes Microsoft 365 "a native part of your Claude workflows while respecting all existing permissions and security controls." The listing thus pairs two claims: the plugin brings Microsoft 365 into a user's work in Claude, and the permissions and security controls already in place continue to be respected.